Several teams at Hana's company use Cowork, and as the platform administrator she wants an inventory of the Cowork sessions that ran in cloud environments managed by Anthropic. The teams are spread over more than one organization.

In the Claude Compliance API these are called remote sessions: Cowork sessions that run in Anthropic-managed cloud environments. One endpoint lists them:

```
GET /v1/compliance/apps/sessions/remote
```

The path contains no organization ID. The listing spans the organizations that the key may read, so what Hana sees depends on the access of the key she calls with. Local sessions have their own listing at `GET /v1/compliance/apps/sessions/local`. To read what happened inside one remote session, she can call `GET /v1/compliance/apps/sessions/remote/{claude_remote_session_id}/messages`.